An analyst who holds a broker's spreadsheet full of hard-coded values can have it rebuilt as live formulas by Claude. The same analyst can ask for a sensitivity tab, or for a coverage model rolled forward from the 10-Q quarterly filing. The changes are made in the Excel workbook itself, and each answer comes with citations to the cells that support it. Anthropic describes this modeling work in its guide "The AI investment firm."